The social-ads-insights skill belongs to Windsor.ai for Social Ads, the Claude marketplace plugin made by Windsor.ai. It reports, ranks, compares and trends paid social performance across five platforms: Meta Ads, TikTok Ads, LinkedIn Ads, Pinterest Ads and Snapchat Ads. The metrics it works with include spend, impressions, reach, frequency, clicks and CTR, which is click-through rate.